`/commit-push-pr` and `EnterWorktree` both changed in Claude Code 2.1.206. The `/commit-push-pr` command now auto-allows `git push` to the repository's configured push remote as well as to `origin`; that remote is `remote.pushDefault`, or the sole remote when only one is configured. `EnterWorktree` now asks for confirmation before it enters a git worktree located outside the project's `.claude/worktrees/` directory.